A statement like "data looks good" is too vague for an automated grader to score well. Claude Managed Agents (beta) pursues an outcome, a declared definition of done, by iterating, grading and revising, and its grader takes the criteria one by one, independently of each other. Loose phrasing therefore adds noise to that cycle. The remedy is a checkable statement such as "CSV has a numeric `price` column". These statements belong in the `rubric` that a developer sends with the `user.define_outcome` event.